**Q: Am I right that Anthropic's Code Review skill can run automatically on pull requests, and that it looks for more than security bugs?**

Yes on both counts. Anthropic says the Code Review skill sets up automated pull request (PR) reviews, and it presents the skill as a way to ship secure code in a CI/CD workflow, the automated pipeline that integrates and delivers code changes. The reviews are meant to catch three kinds of problems: logic errors, security vulnerabilities and regressions. Anthropic's cybersecurity solutions page gives the scope of these checks as the team's full codebase.